"I listed the helper once; doesn't that cover everything?" asks the developer of a meal-planning app whose agent looks up seasonal ingredients, sometimes a handful and sometimes hundreds.

A `multiagent_20261001` config in Claude Managed Agents (beta) has two separate keys. `subagents` configures threads, the isolated conversations a lead spawns for individual tasks. `workflows` configures workflow runs, which suit work with many pieces. Each key has `"type": "enabled"`, a `predefined_agents` list of its own and an `inline_agents` setting of its own. To send reading to the cheaper worker in both threads and runs, list its ID under both keys. In the Python SDK, where `worker` is the `claude-haiku-5-5` agent created beforehand:

```python
multiagent={
    "type": "multiagent_20261001",
    "subagents": {"type": "enabled", "predefined_agents": [worker.id, {"type": "self"}],
                  "inline_agents": {"type": "disabled"}},
    "workflows": {"type": "enabled", "predefined_agents": [worker.id],
                  "inline_agents": {"type": "disabled"}},
}
```